**What happens in Claude Code on January 21, 2027?**

For an organization with HIPAA, zero data retention, customer-managed encryption keys, or a similar compliance setting, the default doesn't move on that date and remains off. For other Team and Enterprise organizations, members signed in to Claude Code through `/login` get a feature switched from off by default to on by default. That feature is MCP skills: skills served by Model Context Protocol (MCP) servers.